**How many round trips does a server tool cost me?**

*With my custom tools on the Claude API, I get a `tool_use` block, run the code, and send a second request with the result. I assumed web search needs the same dance.*

It doesn't. A server tool, such as web search, is run internally by Claude, and the results are incorporated directly into the response. No additional user interaction is required, so there is nothing for you to execute and no `tool_result` block for you to build for it.

One case differs. A response can hold a client `tool_use` block together with a `server_tool_use` block that has no result block yet. That server call is unfinished, and its result arrives in a later response, after you reply with only the client tools' `tool_result` blocks and the same `tools` array.